A newsroom research agent splits each story among several helper agents. The main agent recovers from declined Claude API requests by moving to another model, but the helpers' declined requests simply come back unanswered. The developer added the client-side fallback middleware months ago and assumed that it covered everything.

Fallback applies only to requests that are sent with it. A subagent, a background worker, or a retry handler can send a request without fallback, and that request's refusal is returned as is. The middleware also has a scope limit: it handles only calls to the beta Messages methods.

The developer should trace every code path that calls Claude, confirm that each sends its request with fallback, and check that paths relying on the middleware use the beta Messages methods. A refusal already returned can be retried on another model manually if its category allows.